**I want to adjust one workspace's rate limit with the Anthropic TypeScript SDK. I figured I'd pass the workspace ID to `update`, same as when listing. Correct?**

Not quite. Under `client.organization.workspaces.rateLimits`, only `list` takes the workspace ID first. The `update` method changes one limit, and its first argument is the rate limit ID.

```ts
// GET /v1/organizations/workspaces/{workspace_id}/rate_limits
client.organization.workspaces.rateLimits.list(workspaceID, { ...params });

// POST /v1/organizations/workspaces/{workspace_id}/rate_limits/{rate_limit_id}
client.organization.workspaces.rateLimits.update(rateLimitID, { ...params });
```

Listing a workspace's rate limits is a GET that returns a `WorkspaceRateLimitsPageCursor`. Updating is a POST to a path ending in the rate limit's ID, and it returns a `WorkspaceRateLimit`. Each method takes a params object as its second argument.